**Q: We made a test agent for checking Keycloak against our self-hosted Claude Managed Agents deployment. I figured we'd leave its user around for next time. Any harm?**

Yes, delete that user once any round of testing ends. The test agent's Keycloak user holds the role of every scope, so anyone able to start that agent's sessions has every scope as well.

When you next test how the realm accepts workload authorization grants, create the user the way you would for any agent. Add a user with no group, assign roles on the **Role mapping** tab, and link the deployment's identity provider on the **Identity provider links** tab, with the agent ID as **Username** and the grant's `sub` as **User ID**. The difference is that this user receives the role of every scope.